**Pre-deployment checklist for a Claude Enterprise MCP tunnel on Kubernetes**

Four checks are worth making by hand before the tunnel stack's Helm chart goes onto a cluster.

**1. The network plugin enforces NetworkPolicy.** The chart includes a NetworkPolicy that blocks all ingress to the stack's pods, but the block is real only on clusters whose network plugin enforces it. This matters because the stack's proxy performs no authentication of its caller: a process that can connect to the proxy can get to your MCP servers through it.

**2. An Owner has confirmed the ID and the domain.** Show an Owner the tunnel ID and domain from `values.yaml` and have them compare both with the tunnel's page in claude.ai. The setup component has no way to notice a wrong domain. Docker Compose deployments need the same comparison, using `.env`.

**3. Custom images are the ones that render.** This applies only if you built images for a forward proxy. Confirm that `repository` and `digest` are set under `gateway.image` (for `tunnel-gateway`) and `tunnel.client.image` (for `tunnel-client`), that the pull Secret named in `imagePullSecrets` has been created, and that the rendered output carries your digests.

**4. A reused namespace is free of old Secrets.** If `kubectl create namespace mcp-tunnel` answered `AlreadyExists` because a removed install once lived there, list what remains:

```bash
kubectl -n mcp-tunnel get secrets
```

The error can be ignored only when none of the removed install's Secrets appear, since setup holds on to a certificate authority (CA) that it finds in the namespace. Otherwise, switch to another install name, store the connect token again under it, and delete the `tunnel-connect` Secret if you just created one in the old namespace.